**Q: I've built up skills, a couple of hooks, and an MCP server in one repo with Claude Code. Now a second repo needs the same setup, and another team wants it too. What's the clean way to do this?**

Package the setup as a plugin. Plugins are Claude Code's packaging layer: one plugin bundles skills, hooks, subagents, and MCP servers into a single installable unit. A second repository needing the same setup is the trigger for creating one, since a plugin lets you reuse that setup across multiple repositories. For the other team, you can distribute the plugin through a marketplace.